Device-code sign-in in Claude Desktop on 3P never carries the device identity claim that device-based Microsoft Entra Conditional Access policies evaluate. Browser sign-in carries the claim only when the browser itself is integrated with device identity. Examples of that integration are Microsoft Edge signed in with the work account on an Entra-joined Windows device, and a macOS browser with Microsoft's Enterprise SSO integration deployed.